**Handing refusals to a model the team has already tested**

After testing `claude-opus-5` on its own prompts, a team decides that this model should step in when a safety classifier declines a `claude-opus-5-5` request. The team writes it as the object `{"model": "claude-opus-5"}` and may add up to two more models, for a maximum of three. Free choice is limited, because every named model must be among the requested model's permitted fallback models. These objects go in the `fallbacks` list of server-side fallback, a Claude Messages API feature that requires the `server-side-fallback-2026-07-01` beta.